**Tidying up an agent in one Python request**

When an agent moves away from a team, its description may be outdated, its `team` metadata key obsolete, and its dynamic workflows due to go back to their default of on. One request in the Claude Managed Agents beta covers all three, and fields it doesn't mention are preserved. Nulling `workflows` enables the feature and does not disable it. With an existing `agent`, the Python SDK call is `client.beta.agents.update`:

```python
client.beta.agents.update(
    agent.id,
    description=None,
    metadata={"team": None},
    multiagent={"type": "multiagent_20261001", "workflows": None},
)
```